**Can someone outside our team spot-check a handful of Access Transparency events, and is verifying something we have to do in the first place?**

Verifying is optional. Anthropic maintains the transparency log (in beta), the signed append-only record of your organization's Access Transparency events, whether anyone checks it or not. Verification is how your organization checks the log for itself.

An auditor can follow the same steps you would, on a sample of events that you hand over, given an API key with the Activity Feed scope. With Anthropic's open-source verifier, `axt-verify events FILE` takes such a sample and proves each event is still committed in the log. The log is provided for your information and is not designed or certified to satisfy any security, privacy, or regulatory requirement.